# Design note: why a `skills/list` entry is a full manifest

The MCP Skills Extension (SEP-2640, created 2026-04-23) chose to make each `skills/list` entry complete. An entry carries the skill's `frontmatter` exactly as written in `SKILL.md`, plus the entire `resources` set with digests. The rejected shape was a short summary that the host would expand with a follow-up request.

**Cost for the host.** With complete entries, paging through the listing once is enough. The host can assemble its registry from that pass and needs no second round-trip per skill. The saving is largest for hosts that connect to many servers, or to servers that publish many skills.

**Relation to security.** A skill is instructional text that ends up in front of a model, which makes skill content served over MCP a prompt-injection surface, and the extension imposes security requirements for that reason. The manifest gives the host material for careful handling: from the listing alone it can present a skill for approval, bind the approval to content, and verify every file it reads afterward.

**Work for the server.** Someone has to produce those digests, and the proposal's non-normative SDK guidelines place the job in the server SDK. When a skill is registered, the SDK calculates entry digests and sizes from the registered files and draws resource metadata from the `SKILL.md` frontmatter. It serves the files through `resources/read` and issues a warning if the skill exceeds the extension's limits. It answers `skills/get`, the method that returns one skill's entry by URI, and it answers `skills/list` where the server's set of skills is bounded.